**I know the Claude API's error JSON from curl: `error.type`, `error.message` and so on. What are those called on the Python exception?**

In the latest Anthropic Python SDK, `anthropic.APIStatusError` exposes them as attributes:

| Attribute | Comes from |
|---|---|
| `e.status_code` | HTTP status |
| `e.type` | `error.type` |
| `e.api_message` | `error.message` |
| `e.request_id` | `request_id` |
| `e.details` | `error.details`, if any |
| `e.error_code` | `error.details.error_code`, if any |

The message text lives in `api_message`, which is the one name that's easy to guess wrong. The last two attributes are conditional: they hold a value only when the error response includes details or an error code, so avoid logic that assumes every failure has them.